**Planning to auto-approve any plugin version that isn't `remote` or `privileged`. See any holes?**

Two of them. In the Claude Enterprise Plugins API, `reach` summarizes how far a version extends on members' machines and beyond, and your rule would wave through `null`. That value means unclassified. It can appear on versions stored before components were recorded, and on versions where a skill's `SKILL.md` or a command file couldn't be read. Under today's rules an unreadable file never yields `contained`: unless the version is `remote`, it reads `null` or `privileged`.

The second hole is age. The server normally works out `reach` when the version is stored, using the rules in force then, so an older version's value may understate how far it actually reaches.